CKAN MCP Server, a Claude marketplace plugin for CKAN-based open data portals, has 20 tools named in its listing. The first four in the list are its dataset and resource tools: `ckan_package_search`, `ckan_find_relevant_datasets`, `ckan_package_show` and `ckan_list_resources`. The other 16 include tools whose names refer to organizations, groups, tags and the DataStore.